**I've been looking at the Morningstar connector for Claude, and I assumed it only supplies raw investment data, with no research or commentary. Have I got that right?**

No, its scope is wider than data. According to its listing in the Claude marketplace, the Morningstar connector gives access to a growing library of what the listing calls "AI-ready capabilities." Three are named: global analyst research, market analysis, and key investment data. Data is therefore one part of the offering, alongside research from analysts and analysis of markets. The listing introduces these three with the word "including" and describes the library as growing, so it doesn't present them as a complete set. Its stated purpose is to make it simple to power AI apps and tools with Morningstar's content, which the listing describes as "trusted."